**SDK thread helper during repeated fallbacks**

The SDK thread helper for message threads (beta) sends the full conversation in a new create request on every turn for as long as the Claude API keeps answering from a fallback model under server-side fallback. The reason is that the API stores none of those turns. Once the model you requested produces a response, the helper switches back to continue requests, which carry only new messages. Moving the conversation to the fallback model is left to your code: start a new thread from the helper's params, set `model` to that model, and omit `fallbacks`.